Imagine an agent in Claude Managed Agents that inspects a Jupyter notebook, produces a summary file, then fixes a misspelled heading in that file. Loading the notebook uses `read`, which also handles text, images and PDFs from the local filesystem. Saving the summary locally uses `write`. Swapping the misspelled string for the right one uses `edit`, which works by string replacement. All three come with the prebuilt `agent_toolset_20260401`.